Before handing a rival analysis to his board, the owner of a regional solar installer wants to know where its information will come from and how far back the news will reach.

The `competitive-brief` skill in the Marketing plugin of Anthropic's `knowledge-work-plugins` repository spells out the process. It tells Claude to research each competitor using web search across five areas:

1. The company website: homepage messaging, product pages, about page and pricing page
2. Recent news from the last 6 months: press releases, funding announcements, product launches and partnerships
3. Content strategy: blog topics, resource types, social media presence, webinars and podcasts
4. Review sites and comparisons: third-party comparisons, analyst mentions and customer review themes
5. Job postings, which are optional

He can tell the board that the news window is 6 months and that the same areas apply to every competitor.